Before his team installs a finance add-on for Claude, a platform engineer wants to know what is inside it and where its calculations are carried out. The add-on in question is Pyvar Regulatory, a plugin in the Claude marketplace.

Its listing answers both questions under "What's included". The plugin contains a skill named `pyvar-regulatory`, and that skill runs pyvar's 30 regulatory-capital functions on the live pyvar.com API. The engineer can therefore note three details for his colleagues. The component type is a skill, the number of functions is 30, and the place where those functions run is pyvar's live API at pyvar.com. He can check these details himself at claude.com/marketplace/plugins/pyvar-regulatory, the page that also carries the "Add to Claude" link.